**Worked example: Claude Code variables for Claude Models on Google Cloud (Anthropic managed)**

A developer uses Claude Code with Claude Models on Google Cloud (Anthropic managed) and fills in the variables that identify her project, workspace and endpoint. The example covers only those variables, and the values in angle brackets are placeholders.

**Stage 1: a direct connection.** She puts her Google Cloud project ID in `ANTHROPIC_GOOGLE_CLOUD_PROJECT` and her workspace ID in `ANTHROPIC_GOOGLE_CLOUD_WORKSPACE_ID`, under the `env` key of `~/.claude/settings.json`:

```json
{
  "env": {
    "ANTHROPIC_GOOGLE_CLOUD_PROJECT": "<project-id>",
    "ANTHROPIC_GOOGLE_CLOUD_WORKSPACE_ID": "<workspace-id>"
  }
}
```

She leaves out `ANTHROPIC_GOOGLE_CLOUD_LOCATION`. That variable is the Google Cloud location that Claude Code puts in the request URL, and its default is `global`, which is the location she wants. The workspace ID cannot be left out at this stage on any version, because no base URL is set.

**Stage 2: a gateway.** Her team later routes requests through an LLM gateway. She overrides the endpoint URL by adding `ANTHROPIC_GOOGLE_CLOUD_BASE_URL`:

```json
{
  "env": {
    "ANTHROPIC_GOOGLE_CLOUD_PROJECT": "<project-id>",
    "ANTHROPIC_GOOGLE_CLOUD_WORKSPACE_ID": "<workspace-id>",
    "ANTHROPIC_GOOGLE_CLOUD_BASE_URL": "<gateway-url>"
  }
}
```

**Is the workspace ID still needed?** The answer depends on her Claude Code version:

| Version | `ANTHROPIC_GOOGLE_CLOUD_BASE_URL` | Workspace ID |
| :- | :- | :- |
| Earlier than v2.1.307 | not set | required |
| Earlier than v2.1.307 | set | required |
| v2.1.307 or later | not set | required |
| v2.1.307 or later | set | not required |

Her laptop runs v2.1.307, so with the base URL in place the workspace ID is no longer required there. A colleague whose installation is older must keep it.